AirOps provides an agentic platform for AI search strategy, content and multichannel execution. Anthropic placed it among the tools for marketing and creative work when it announced additions to Claude Marketplace on November 4, 2026. According to that announcement, AirOps helps marketing teams analyze brand performance in AI search and tie the results to pipeline and revenue.